Coverage under Anthropic's Business Associate Agreement (BAA) and access to Covered Models like Claude Fable 5 (which need 30-day data retention) don't come together on a Claude API organization that lacks the HIPAA configuration. Zero data retention (ZDR) brings BAA eligibility and removes those models. Standard retention brings the models and no BAA coverage, which means protected health information (PHI) has to be kept out. This split applies to the regular first-party (1P) Claude API; the HIPAA-ready API offers both.